**Two `POST` routes that define a telemetry destination**

`CreateAccountTelemetryDestination` and `UpdateAccountTelemetryDestination` authorize creating and updating telemetry destinations on Claude Platform on AWS.

```text
POST /v1/organizations/telemetry_destinations        CreateAccountTelemetryDestination
POST /v1/organizations/telemetry_destinations/{id}   UpdateAccountTelemetryDestination
```

A destination can export telemetry from every workspace in the organization, in every region. For that reason both actions should go only to principals trusted with all of that telemetry. They are account-scoped and take `Resource: "*"`.